For a year, Gideon has worked out plot twists for his detective novel in conversations on Claude Pro. He is ready to close the account, but he keeps wondering what happens to all that brainstorming once it is closed.

The answer is that he loses access to it. Deleting a consumer Claude account is permanent, and saved chats are no longer available afterward. For anyone who wishes to keep their data, Anthropic recommends exporting it before deletion.

Gideon's sequence follows from that. He exports his data while the account still exists. As a Pro subscriber, he also cancels the subscription from his Billing settings and waits until the current subscription period ends. Only when the export is done and the subscription has lapsed does he open "Settings," select "Account," click "Delete Account" and follow the prompts.